"Which switch makes Claude reason between lookups?" asks a developer whose pharmacy-locator agent checks several stores in sequence. She has just moved the agent's requests from manual extended thinking to adaptive thinking and assumes one more setting is needed.

The feature she means is interleaved thinking, which lets Claude think between tool calls, including after tool results come back. On the Claude API it is automatic whenever a request uses adaptive thinking, the mode in which Claude determines its thinking allocation dynamically. Her new requests already have it, with nothing further to add.

The answer would differ had she stayed with manual extended thinking. In that mode, interleaved thinking support depends on the model, so she would need to check her model in the "Interleaving by model" reference before relying on reasoning between store lookups.